**Q: Which tools does the AllTrails plugin give Claude? Exact names, please.**

The AllTrails plugin in the Claude marketplace lists five tools:

- `find_trails_near_location`
- `get_trail_weather_overview`
- `find_trails_within_bounds`
- `search_trails_by_name`
- `get_trail_details`

Going by their names, three of the five are ways of locating trails. One finds trails near a location, another finds trails within bounds, and a third searches for trails by name. The remaining two begin with `get_` and are named for retrieving information about a trail: a weather overview in one case and the trail's details in the other. Together these five tools are what the AllTrails listing shows for finding a hike directly in Claude.